**Keeping the load-test workspace reachable**

The deploy pipeline of a parking-reservation app signs in to Claude Platform for its main workspace and also needs a load-test workspace. Twice a teammate has switched that second access off by hand, and the developer keeps a checklist item for turning it back on.

The Anthropic Terraform provider can replace the checklist. A federation rule's own `workspace_id` enables the rule in one workspace, and each `anthropic_federation_rule_workspace` resource enables it in one more. Declare one such resource for the load-test workspace. If someone then disables the rule in that workspace outside Terraform, the next `terraform plan` shows the change and the next `terraform apply` enables the rule there again.

While the rule's `applies_to_all_workspaces` is `true`, it is enabled in every workspace, and creating the resource or disabling the rule by hand only edits its `workspace_ids` list.